**Unlisted access that can come back**

Unlisted access on a Claude Tag Bundle includes access to a disconnected GitHub organization and to a repository that the GitHub App stopped reaching. Reads don't show it, and clearing both repository lists doesn't remove it. If the connection or the repository returns, the access can work and be listed again. Change it in claude.ai. One exception exists in the Claude Tag API (beta, Claude Enterprise organizations only): adding `owner/*` drops access to the repositories that the GitHub App stopped reaching in that GitHub organization.